Before each upload, a plant identification app should report whether a garden photo is small enough for Claude to process unchanged. The developer's first attempt compares file sizes in kilobytes, which predicts nothing useful.

The Claude API measures an image in visual tokens, calculated from its pixel dimensions. Each side is divided by 28 and rounded up, and the two results are multiplied:

```python
import math

def visual_tokens(width, height):
    return math.ceil(width / 28) * math.ceil(height / 28)

visual_tokens(800, 600)    # 29 * 22 = 638
visual_tokens(1000, 1000)  # 36 * 36 = 1296
```

The app compares the count with the model's maximum: 4784 for Claude 4.7 and later models, 1568 for all other models. The long edge has its own limit too, 2576 px and 1568 px respectively. An image over either limit is downscaled before Claude processes it.